**Tracing an altered opening message to its origin**

Something in a harness, the code assembling Claude API requests, rewrites the first user message between turns. On preserved-thinking models such as Claude Mythos 5.2 and Sonnet 5.5+, that edit invalidates the later `thinking` blocks. Comparing a pair of that conversation's requests exposes it as `messages[0] (user) content[0] (text) changed`. A modified system prompt would show as `system[0] changed at char 78`, and a deleted block as `messages[2] (user) content[1] (text) removed`. These outputs, each matching a single edit and a single place in the code, are attribution lines, and `prefix_diff.py` prints them.